The SEO by Markifact plugin, according to its Claude marketplace listing, gets its reporting through Markifact's SEO MCP. That connection pulls reports from two services, Google Search Console and Bing Webmaster. With those reports brought into Claude, the plugin serves its listed purpose of tracking a site's rankings, traffic and indexing. SEO here is short for search engine optimization.